**`timing.json` in Agent Skill evals**

`timing.json` is the file that records what one Agent Skill eval run consumed: its token count in `total_tokens` and its duration in `duration_ms`. Write it when the run completes.

```json
{
  "total_tokens": 84852,
  "duration_ms": 23332
}
```

An eval runs each test case once with the skill and once as a baseline, without the skill or with a previous version. Comparing the two runs' `timing.json` values shows the skill's cost. A skill that dramatically improves output quality but triples token usage is a different trade-off from one that is both better and cheaper.